**Q: I went to update my Claude profile, but only the bio and photo seem editable. My only paid plan is through my company's Enterprise org. Am I in the wrong place?**

Your plan may explain it: someone whose only paid plan is Team or Enterprise may only be able to edit their bio and photo. More generally, adding or changing the name, bio, links, or collections on a Claude profile requires a paid plan. To edit, open your profile, click "Edit" or the pencil icon, make your changes, then click "Save." You may need to click the three dots and then "Edit profile" to get there. Claude profiles are in beta on Ultra plans and aren't available in Claude Mobile.